Once your code creates a profile for each customer and sends its ID to the Claude API, the next job is to verify the result. Look at the requests you make for end customers, the people who use Claude through your product or platform, and check that an ID is present on them. This verification is the second of the setup steps for user profiles.